Almost all of an unmanaged research agent's context can be raw file content. In one measured run, 8 file-read results occupied roughly 322,946 tokens, about 96.3% of a 335,279-token final context. Everything else was small by comparison: roughly 1.9% for records of tool calls, 1.7% for the agent's reasoning text, and 0.1% for the user's task prompt. These figures came from the baseline run, the session without any context management, in the Claude Cookbook notebook on context engineering published March 20, 2026.